**Typing @ shows an empty list**

Fatima staffs the help desk at a university department. A lecturer reports that typing @ in a chat brings up no files, although the feature was switched on and Google Drive is connected.

In Claude Desktop on 3P (third-party), the feature is `mcpFileMentionsEnabled`, which lets members find and reference their own Google Drive and Box files with @. Even when it is `true`, nothing is listed in three cases, and Fatima checks each one:

- `mcpPersistentAlwaysAllowEnabled`, the key that offers "Always allow" for MCP tools, is `false`.
- The server's `toolPolicy` blocks the search tool or makes it ask.
- The organization is an Admin Console organization under HIPAA.

She finds that `toolPolicy` asks for the search tool, which explains the empty list.